`promptfooconfig_retrieval.yaml` and `promptfooconfig_end_to_end.yaml` are the two Promptfoo config files that orchestrate evaluation in the Retrieval Augmented Generation (RAG) cookbook of Anthropic's claude-cookbooks repository. The evaluation logic is divided between them. The first evaluates the retrieval system in isolation, and the second evaluates end-to-end performance. Each file defines sections such as prompts, providers and tests.